Speed-to-lead, the lead-sorting skill in Anthropic's Small Business plugin, has a tiebreak rule: "When torn between two buckets, take the more attentive one." Its buckets are Hot, Qualified, Unclear and Out of scope, and Hot is the one routed to a human now. The skill justifies the rule by comparing the two possible errors. Treating a qualified lead as hot costs the owner one glance, and treating a hot lead as qualified can cost the job.